**I've been logging `created_at` from Claude Managed Agents webhooks as the time Anthropic sent the request. On a retried delivery it looked well behind the moment my server received it. Is a clock off somewhere?**

That gap is expected, because `created_at` does not describe the request. It is the moment the event occurred, for example `2026-03-18T14:05:22Z` for a session going idle. It says nothing about when a given delivery was attempted.

The attempt has its own clock, the `webhook-timestamp` header, which arrives on every delivery alongside `webhook-id` and `webhook-signature`. Choose the field by the question you are answering. To record when the session changed state, read `created_at` from the JSON envelope. To record when Anthropic tried to deliver the notification, read `webhook-timestamp` from the headers. A log line that stores both keeps the two moments apart.